A publishing house uses Claude Enterprise for manuscript editing workflows. Its developer has created an AWS KMS key and handed the ARN to the organization's Owner, who needs to know where to enter it.

For Claude Enterprise, a customer-managed encryption key (CMEK) is added in claude.ai. It covers the whole organization, and adding it is permanent. The steps are:

1. Open the Data and privacy page under **Organization settings** (`https://claude.ai/admin-settings/data-privacy-controls`) and find **Encryption keys**.
2. Click **Add key**, enter a **Display name** and select **AWS KMS**.
3. Select the checkbox confirming that you have read the CMEK documentation, then click **Continue**.
4. Check that the key policy contains the **Organization ID for the key policy** shown in the dialog box.
5. Paste the ARN into **KMS key ARN** and click **Add**.

Only an Owner or Primary Owner performs this setup.